**Walkthrough: giving an internal authorization server a path through a Claude Enterprise MCP tunnel**

Suppose a team runs an MCP server at `docs-mcp.example.corp` and its OAuth authorization server on an internal host. The team deploys the tunnel stack with Helm and uses the chart's egress policy.

A route pairs a name with an internal URL. Routes may point only at MCP servers that require OAuth and, where sign-in depends on it, at their authorization server. That server needs a route in two cases: it sits inside your network, or its source-IP allowlist blocks Anthropic. The first case applies here.

```yaml
gateway:
  config:
    routes:
      docs: http://docs-mcp.example.corp:8080
      sign-in: https://auth.example.corp:8443
networkPolicy:
  egress:
    enabled: true
    mcpServers:
      - {labels: {app: docs-mcp}, namespace: docs, port: 8080}
      - {cidr: 10.0.12.9/32, port: 8443}
```

Both names stay within lowercase letters, digits, and hyphens, and both URLs stop at the port, in the form `scheme://host:port` with no path. Because `sign-in` uses `https://`, the proxy settings also need `include_system_cas` or a mounted `ca_file`.

The `mcpServers` list shows the two kinds of entry, one matched by labels, namespace, and port, and one matched by CIDR and port. Its first entry ends the default rule that allows pods in the release's namespace, so an MCP server that lives there needs an entry too.

If this network also has a forward proxy, the egress policy needs that proxy's port and IP ranges under `anthropic`, for example `anthropic: {port: 3128, cidrs: [10.20.0.15/32]}`. A team that sets up a forward proxy without using the egress policy leaves `networkPolicy` out of the values that it merges.